**Diagnose the context growth, then pick the Claude API feature**

Before configuring context management for an agent built on the Claude API, look at what is filling its window or getting lost. If commentary and user follow-ups have piled up into a long conversation, the fit is compaction (beta), which replaces the transcript with a summary. When the bulk is file contents or API responses that could be requested again, the answer is tool-result clearing (beta), which removes old results. Findings that vanish when a new session starts point to the memory tool, which persists notes in external storage.